Users who want to run coding tasks from a desktop application instead of a terminal can do so if they are on a Pro, Max, Ultra, Team, or Enterprise plan. Each of those five plans lets the subscriber open Claude Code inside the Claude desktop app. Anthropic confirms this desktop access for Claude Code on the tool's product page.